**Assembling `content` when a model refuses mid-stream**

A streaming client accumulates blocks while `claude-opus-5-6` writes, and then a refusal triggers server-side fallback on a Claude API request with the Resumable Messages beta enabled. Everything the model finished belongs in `content`. The block it was still writing does not, and it should disappear from the user's view as well. Its `index` passes to the `fallback` block. The client recognizes the block to drop because it closes with `incomplete: true`.